**On-call runbook: sorting Claude API failures in a Python service**

Use this runbook when a service built on the `anthropic` Python SDK reports failed requests. Match the log entry to a row first.

| What the log shows | What the SDK does with it |
|---|---|
| Connection error | Retries automatically with exponential backoff |
| Status 408, 409 or 429 | Retries automatically with exponential backoff |
| Status 500 or higher | Retries automatically with exponential backoff |
| `anthropic.APITimeoutError` | Raises it on a timeout, and retries as `max_retries` allows |

**Step 1: check the retry setting.** Find `max_retries` in the service's code. A value of `max_retries=0` disables automatic retries, so every failure in the table reaches the application on the first attempt.

**Step 2: check for a recent SDK upgrade.** If failures began after `anthropic` moved to 1.0 or later, look at how the timeout object is built. `httpx.Timeout` from the `httpx` package is rejected or fails at request time on these versions. `anthropic.Timeout` and `httpx2.Timeout` are both safe, since the two names refer to a single class.

**Step 3: hand off upgrade work.** Leftover `httpx`-era code is a migration task, and two resources cover it. One is the `/claude-api upgrade python` command. The other is the v1 migration guide, published at `https://github.com/anthropics/anthropic-sdk-python/blob/main/MIGRATION.md`. Include both in the ticket for the owning team.